**A client has a valid token, but it doesn't cover the operation being called. What should my MCP server send back so the client knows what to ask for?**

Send a scope challenge. For a runtime request whose token has too little scope, the Model Context Protocol (MCP) authorization specification (2026-07-28) says the server SHOULD reply with `HTTP 403 Forbidden`, per RFC 6750 Section 3.1, plus a `WWW-Authenticate` header that uses the `Bearer` scheme and these parameters:

- `error="insufficient_scope"` names the kind of failure.
- `scope="required_scope1 required_scope2"` gives the minimum scopes that the operation needs.
- `resource_metadata` holds the URI of the Protected Resource Metadata document, which keeps the reply consistent with 401 responses.
- `error_description` is optional text for a human reader.